A developer at a training company has been asked to automate the firm's online seminars on Zoom and wants to know how many web calls exist for them and where the addresses start. The partner-built Zoom plugin in Anthropic's knowledge-work-plugins GitHub repository carries a Zoom Meetings API reference, `skills/rest-api/references/meetings.md`, that answers this. It sorts endpoints into 19 groups called tags, and Webinars is the largest, with 53 operations. Every path is relative to the base URL `https://api.zoom.us/v2`, so listing a user's webinars means calling:

```
GET https://api.zoom.us/v2/users/{userId}/webinars
```

The file is an inventory for discovering endpoints. Scope names are defined per operation, so it tells the developer to check the Zoom API Hub operation page for the exact scopes before implementing any call.